**Q: I expected `input_tokens` to drop only after the cache warmed up. Why is it close to zero on both cold and warm Claude requests?**

With prompt caching in the Messages API, `input_tokens` counts only the tokens after the final cache breakpoint, the last block marked with `cache_control`. In the four-breakpoint pattern (tools, instructions, RAG documents, conversation), the last breakpoint sits on the final user message. Almost nothing follows it, so `input_tokens` is near 0 on the first request and on later ones alike.

The rest of your prompt appears in the other two `usage` fields. On the first request it is counted in `cache_creation_input_tokens`. Later, previously cached tokens appear in `cache_read_input_tokens`, and the newest turns in `cache_creation_input_tokens`.